Current-request thinking is the one kind of thinking that counts toward `max_tokens` on the Claude API. It is billed as output and takes up room in the context window. Thinking that arrives from the past is treated differently: whether it came from an earlier request of the turn in progress or from an earlier turn, it never counts toward `max_tokens`.